"Renewal prep" is a hypothetical plugin for customer success that Anthropic's Claude Cowork product guide uses to illustrate how plugins work. With it installed, the user types a slash command followed by an account name:

```
/prep-renewal Acme Corp
```

Claude then runs the whole chain: it pulls the account from Salesforce, checks recent Zendesk tickets, skims the last three Gong calls, and puts a briefing in a Google Doc. Without the plugin, the user explains that sequence to Claude every time.